Extend is a plugin listed in the Claude marketplace under the tagline "Turn documents into structured data." Its listing names four things that a user can do to documents from chat: parse them, extract from them, classify them and split them. The marketplace page for Extend carries an "Add to Claude" link and a list of the tools that come with the plugin.